Sendcloud has a listing in the Claude marketplace on claude.com, found at claude.com/marketplace/plugins/sendcloud-mcp. The listing carries the tagline "Manage your shipping without leaving the chat." In the listing's own words, Sendcloud is Europe's leading shipping platform and is trusted by 30,000+ merchants. Both that ranking and the merchant count are claims made by the Sendcloud listing itself.